How does an alias for a Claude model work, and how does a pinned snapshot work? A developer settling on the model identifier to write into a Claude API application may need both answers, together with an account of how model IDs function in general. Claude Platform handles the three subjects in one place, https://platform.claude.com/docs/en/about-claude/models/model-ids-and-versions, the page called "Model IDs and versioning".